**Asked to approve the same folder twice**

Nkechi tests her library on two WSL 2 distributions on one Windows PC, and she cloned it to the same path in each. Yesterday she approved the folder for Claude Code Desktop in the first distribution. Today, in the second, she is asked again and suspects the app forgot her answer.

Nothing was lost. The prompt is the workspace trust dialog, which appears for the first session in a folder. In WSL sessions, the Code tab sessions that run inside a WSL 2 distribution, trust is granted for a distribution and a folder together. Approving a folder in one distribution doesn't make it trusted in a different distribution, and it doesn't carry over to the same path on Windows either. Nkechi grants trust in the second distribution separately, and she would do so again for that path on Windows.